**Tracing where a browser `tool_result` gets its content**

*Debugging a strange answer. I can see a `tool_result` going back to Claude after a browser action, but nothing in my code creates it. Where is it coming from?*

The SDK creates it. With the browser or computer toolset, both in beta in Anthropic's Python and TypeScript SDKs, each call from Claude first goes through the checks you configured. A call that passes is sent to your driver, the component that operates the browser or desktop. The SDK then takes whatever the driver returned for that call and builds the `tool_result` from it. If the content looks wrong, start by inspecting what your driver returned for that particular call.